A competitor-pricing report that must show current prices depends on reading the live web. For a Claude Managed Agents job like that, switch on the agent's web tools in the `configs` of its built-in toolset: `web_search` and `web_fetch` each get `enabled: true`. In an environment with `limited` networking, the sites must also be listed in `allowed_hosts`. The TypeScript example uses the SDK's beta namespace.

```typescript
const agent = await client.beta.agents.create({
  name: "Pricing Researcher",
  model: "claude-opus-5-6",
  tools: [
    {
      type: "agent_toolset_20260401",
      default_config: { enabled: true, permission_policy: { type: "auto" } },
      configs: [
        { name: "web_fetch", enabled: true },
        { name: "web_search", enabled: true },
      ],
    },
  ],
});
```